The `cold-start-interview` skill of the ip-legal plugin (Anthropic's claude-for-legal repository) can be run again after setup is complete. One trigger is the flag:

```
/ip-legal:cold-start-interview --redo
```

The other is an explicit request from the user, such as "let's redo the interview" or "my enforcement posture changed". In either case the skill instructs Claude to conduct the interview again and to show a diff before overwriting the existing practice profile, the file that records how the practice does IP work.